The `instrument-data-to-allotrope` skill is installed in Claude Code by placing its files in a skills directory. Download the skill's ZIP file and, on your own computer, unzip it into a new folder named `instrument-data-to-allotrope` inside `~/.claude/skills/`. The result is correct when the skill's `SKILL.md` file ends up at exactly this path:

```
~/.claude/skills/instrument-data-to-allotrope/SKILL.md
```